**Q: I'm starting the AI Fluency Framework Foundations course on Claude Academy. What does "Delegation" mean there? Is it just handing work off to a chatbot?**

It covers more than handing work off. In AI Fluency Framework Foundations, Delegation is the first core competency of AI Fluency, and it is about making considered choices on who does what. For any piece of work, you decide which parts to do yourself, which parts to tackle together with AI, and which parts AI can handle independently. You then decide how to distribute the tasks accordingly. Keeping a task for yourself is a valid Delegation decision, just as much as giving one to an AI system is.